Wen maintains a setup script that several teams at a logistics firm copy into their projects. She wants the script to print details of the Anthropic organization in use, and her draft begins by prompting each person to paste in an organization ID. Most of her colleagues have no idea what theirs is, so the script stalls at the first question.

The prompt can go. The Claude API's Get Current Organization endpoint, `GET /v1/organizations/me`, takes no organization ID in its path. The last segment is the literal word `me`, typed exactly that way, and it resolves to the organization associated with the authenticated API key. The endpoint is documented in the beta section of the Claude API reference.

Wen's script now requests the same URL, `https://api.anthropic.com/v1/organizations/me`, for every team. The key that authenticates the request determines which organization comes back.